**Spotting a failed code execution block**

*Where does the failure reason live? I'm writing the error branch for Claude's code execution results in Go and there's no `error` value to check on the block.*

Look at `b.Content.ErrorCode`. The Anthropic Go SDK signals when to read it through `b.Content.Type`, and the rule varies by block. For a `BashCodeExecutionToolResultBlock`, read it for any type other than `"bash_code_execution_result"`. For a `CodeExecutionToolResultBlock`, read it when the type is neither `"code_execution_result"` nor `"encrypted_code_execution_result"`.

```go
case anthropic.BashCodeExecutionToolResultBlock:
    if b.Content.Type != "bash_code_execution_result" {
        fmt.Println("error:", b.Content.ErrorCode)
    }
case anthropic.CodeExecutionToolResultBlock:
    switch b.Content.Type {
    case "code_execution_result", "encrypted_code_execution_result":
        // not an error code case
    default:
        fmt.Println("error:", b.Content.ErrorCode)
    }
```

These cases belong inside `switch b := block.AsAny().(type)` while looping over `response.Content`.